**Is the model's name enough when Claude picks an LLM for generated code?**

*My tool has Claude scaffold small AI apps. I already say "use Claude Opus 5.6" in the prompt, so I assumed that covers it. Anything missing?*

Add the model ID as well. The name ("Claude Opus 5.6") is the readable label, and the model ID, also called the model string, is the exact value an app has to specify. For Claude Opus 5.6 that value is `claude-opus-5-6`. When an LLM-powered app needs to specify a model string, give Claude both pieces:

```text
When an LLM is needed, please default to Claude Opus 5.6 unless the user requests
otherwise. The exact model string for Claude Opus 5.6 is claude-opus-5-6.
```

This wording sets a default and still lets a user ask for something else. For another default model, substitute its name and its own model ID.